**401 halfway through EFS storage setup**

*Admin API calls worked earlier, after `ant auth login --profile admin --admin`. Now I get 401. Platform setup, Claude on Google Cloud.*

The admin access token is short-lived, so it has probably expired. While you set up storage for Enterprise Frontier Safeguards (EFS, in beta) on Google Cloud, the fix for a 401 from an Admin API call is to rerun the export and retry:

```bash
export ANTHROPIC_AUTH_TOKEN=$(ant auth print-credentials \
  --profile admin --access-token)
```

This sets `ANTHROPIC_AUTH_TOKEN` again from the `ant` CLI's `admin` profile. Switching to a Console Admin API key won't help here, because that kind of key can't save EFS buckets or encryption keys.